The Claude apps gateway is one stateless Linux binary, and it coordinates through Postgres. An organization therefore deploys it the same way it deploys any other stateless service in its environment. Placement matters in two directions: developers running Claude Code must be able to reach the gateway over HTTPS, and the gateway must be able to reach the organization's identity provider (IdP). The gateway should stay inside the organization's network and receive the same care as any service that holds a production credential.